The cache date on stored Claude Platform content, such as the claude-api skill's language-specific files, is worth noting whenever that content is used, because a cached copy may be outdated. Cached files are the fallback when a live fetch fails, for example through a network problem or a changed URL. For current information, the places to check are platform.claude.com and the Anthropic SDK repositories on GitHub.